**Handling unknown permission reasons in a Managed Agents client**

Client code that branches on why the Claude Managed Agents (beta) server held or denied a tool call needs a fallback for values it has not seen, because the list of grounds is an open registry. The value is a string capped at 64 characters. For a call held for approval (`ask`), it serves program logic and audit records and is not text to show end users. The field is `reason_code`, found on `ask` and `deny` judgements when the resolved permission policy is `auto`.